Two testers at a publishing firm compare notes on the same remote Model Context Protocol (MCP) server. Partway through a session, the server refused one request and demanded fresh authorization. After signing in again, Mei saw her request go through by itself in the terminal, while Jonas, working in a browser, was prompted to repeat what he had done. Jonas suspects a bug.

Both saw the MCP Inspector behaving as designed. A mid-session challenge is a server's refusal of a single request with a `401` or a `403 insufficient_scope` after the connection is already up. What follows the renewed OAuth authorization depends on the client: the Inspector's command-line client (CLI) retries the refused request automatically, and the web client asks the user to retry the action. Jonas only needs to run his action again when asked.